**Q: I'm building a per-key spend table from the Claude API's cost analytics. Can I include one key plus the usage that didn't come through any key?**

Yes. On the beta endpoint `GET /v1/organizations/analytics/cost`, the `api_key_ids[]` filter selects usage authenticated by specific API keys, given as tagged IDs (`apikey_...`), whichever identity the usage is attributed to. Add an empty entry, `api_key_ids[]=`, to also match usage that no API key authenticated.

```
GET /v1/organizations/analytics/cost?starting_at=2026-03-01T00:00:00Z&api_key_ids[]=apikey_...&api_key_ids[]=&group_by[]=api_key_id
```

With `group_by[]=api_key_id`, cost is broken out per key, and usage without a key appears with a null `api_key_id`, so make your table handle that null value.